The remediation plan produced by reg-gap-analysis, a skill in the privacy-legal plugin of Anthropic's claude-for-legal repository, opens with a work-product header taken from `## Outputs` in the plugin's config file; that header differs by user role. The plan states the effective date and when enforcement begins, followed by four parts. "Must-do before enforcement" and "Should-do (lower risk, not blocking)" are tables with Gap, Fix, Owner, Due and Status columns. "Already compliant" lists requirements with no gap, useful for the "we're mostly fine" message. "Accepted gaps" carries a documented rationale and who accepted the risk.